**Tenant Restrictions for Claude**

Tenant Restrictions are a network-level access control feature for Claude, available to members of Enterprise plans and Console organizations. IT administrators use the feature so that people on the corporate network can reach only approved organizational accounts, which prevents unauthorized use of personal accounts from that network. The restriction extends beyond conversations: it also applies to artifacts, including Claude Docs.